Scrolling through the organization list at `platform.claude.com`, a developer at a solar-panel installer can't find the company's top-level account. She wanted to create a credential there for a script that reads Claude activity.

The account is absent by design. A Claude Enterprise tenant has one parent organization, which centralizes identity, SSO and SCIM for the workload organizations beneath it, known as linked organizations. Parent organizations don't appear in Claude Console, and they carry no workloads, no Claude API keys and no Admin API keys.

Her script needs the Compliance API with a Compliance Access Key, and that key is created in claude.ai rather than in Claude Console. A primary owner or organization owner opens **Organization settings**, selects **API** and creates the key on that page. A key made there covers one organization.